**`spring-ai-starter-mcp-client-webflux`**

`spring-ai-starter-mcp-client-webflux` is the Spring AI starter that WebFlux-based Java applications can use instead of `spring-ai-starter-mcp-client` when acting as Model Context Protocol (MCP) clients. It provides similar functionality but uses a WebFlux-based implementation of the Streamable HTTP transport, and it is recommended for production deployments. The Maven dependency is:

```xml
<dependency>
    <groupId>org.springframework.ai</groupId>
    <artifactId>spring-ai-starter-mcp-client-webflux</artifactId>
</dependency>
```